# How the Claude Desktop configuration endpoint judges an Admin API key

The configuration edited in Claude Desktop's Enterprise Admin Console can be read and replaced as one JSON document through the Admin API, at `https://api.anthropic.com/v1/organizations/desktop_config`. Each request carries an Admin API key in the `x-api-key` header. Three status codes report trouble with that key, and each points to a different kind of trouble.

A `401` concerns the key's standing: the key is unknown, or it has been deleted, disabled, or has expired.

A `403` concerns permission. A scope is a named permission selected when the key is created, and this endpoint uses two of them. Reading the configuration takes `read:desktop_config`, and replacing it takes `write:desktop_config`. A request made without the scope it needs receives `403`, and so does a request whose key isn't an organization-level key.

A `404` covers key problems that many developers would expect under one of the other codes. Leaving out the `x-api-key` header produces `404`, and sending a malformed key does too. The endpoint therefore treats an absent or malformed key (`404`) differently from an unknown, deleted, disabled, or expired one (`401`). The same `404` appears when the key was created in an organization other than the one that holds the Claude Desktop deployment.

That last case is the reason key creation begins with a switch of organization. The Primary Owner signs in at claude.ai, changes to the Claude Desktop deployment's organization, and only then opens **Organization settings > API** and clicks **Create key**. If the two scopes aren't offered in that dialog, the Primary Owner should check which organization is selected.